Reaching a CRM, a data warehouse, a project tracker or a design tool from Claude requires a link to that external tool, and Anthropic's role plugins make it through MCP servers. The component that does this, tying Claude to the tools a given role relies on, is called a connector in the GitHub repository anthropics/knowledge-work-plugins.